**Q: My Zoom Video SDK bot on Linux joins, then sits in a while loop with sleep, and none of my callbacks ever run. What am I missing?**

A GLib main loop. According to the Video SDK Linux session-join example in the partner-built Zoom plugin (Anthropic's knowledge-work-plugins repository), a `while/sleep` loop does not dispatch Zoom Video SDK events, so callbacks such as `onSessionJoin` never fire. The example explains that the SDK internally uses Qt/GLib for event dispatching, and says you must run `g_main_loop_run`. Its `main.cpp` does so after joining the session:

```cpp
g_loop = g_main_loop_new(NULL, FALSE);
g_timeout_add(100, glib_timeout_callback, delegate);
g_main_loop_run(g_loop);  // Blocks here, SDK events dispatch on this thread
g_main_loop_unref(g_loop);
```

The `glib_timeout_callback` function checks whether the bot should stop and quits the loop when it should.